`ColumnMetadata` is the Amazon Redshift Data API object that describes one column. In the redshift-api skill reference of Anthropic's claude-tag-plugins repository, its `typeName` holds the Redshift/Postgres type name: `int2`/`int4`/`int8`, `float4`/`float8`, `numeric`, `varchar`/`bpchar`/`text`, `bool`, `date`, `time`/`timetz`, `timestamp`/`timestamptz`, `super`, `geometry`, `hllsketch` or `varbyte`. Its `nullable` field is `0` for a NOT NULL column and `1` otherwise.

```json
{"name": "id", "label": "id", "typeName": "int8", "nullable": 0, "precision": 19, "scale": 0}
```